**My backend is written in a language with no Anthropic SDK, so I send raw HTTP to the Claude API. What's my best option for getting past a refusal?**

Your setup is one of the cases that server-side fallback is meant for. This beta Messages API feature (beta name `server-side-fallback-2026-07-01`) has the API itself retry a refused request on another model, so no SDK is involved. It is a good fit in four situations:

- You call the API over HTTP or from a language without an SDK.
- You want one request to produce an answer even when the first model declines.
- You would rather not keep a list of fallback models current; setting `fallbacks` to `"default"` uses Anthropic's recommendation.
- You have tested a particular model and want it to take over; name it in a `fallbacks` list.